A project's real state is often spread across email threads, Slack channels, meeting notes and project tools, each holding information in its own format. Getting one view of ownership, blocked work and overall standing means bringing those pieces together. Claude, used in Claude.ai with those tools connected, does this job: it queries the sources simultaneously, extracts the relevant updates and produces a single consolidated status tracker.